**Connectors and MCP servers in WSL Code sessions**

Connectors, your own MCP servers and some of the app's own tools were added to Code sessions in WSL by Claude Desktop v7.37095.0 (2026-11-24), for third-party (3P) deployments. They run on Windows, not in the WSL distribution. The MCP settings and tool policy that apply to them are the same as in a local session.